Hana, a QA engineer, has been told that she can ask Claude Code about the staging system's health, but she does not know how to begin or what to type.

With the Grafana (self-hosted) plugin, she installs it, configures her Grafana URL and service account token, and then writes natural-language prompts. The plugin's marketplace listing suggests these examples:

- "Show me all dashboards related to API latency"
- "Query Prometheus for the p99 request duration over the last hour"
- "Create an alert rule for when error rate exceeds 5%"
- "Search Loki logs for errors in the auth service"
- "List all active incidents and their current status"

The plugin also requires Docker. The alert rule prompt is a write operation, which the Editor role enables; Viewer provides read access.